Students using a chemistry homework helper get a hint tool first and an answer checker only after they submit an attempt. The developer rebuilds the tool list at each stage, which can invalidate Claude's earlier thinking on models with preserved thinking and bring a 400 error.

Because every tool is known at the start, the Claude API's mid-conversation tool changes (beta) fit. Declare all tools on the first request, setting `defer_loading: true` on those offered later and leaving at least one not deferred. When the checker is due, name it in a system message:

```json
{
  "role": "system",
  "content": [
    { "type": "tool_addition", "tool": { "type": "tool_reference", "name": "check_answer" } }
  ]
}
```

To withdraw a tool, name it in a `tool_removal` block the same way. Send either beta header, `inline-tools-2026-09-15` or `mid-conversation-tool-changes-2026-07-01`; support for each varies by platform.